**What does the top of a real SKILL.md look like?**

The docx skill, a real-world example in Anthropic's guide "How to create Skills" (November 19, 2025), opens with frontmatter, a block of fields at the top of the file. It has three fields, name, description and license:

```yaml
name: docx
description: "Comprehensive document creation, editing, and analysis with support for tracked changes, comments, formatting preservation, and text extraction. When Claude needs to work with professional documents (.docx files) for: (1) Creating new documents, (2) Modifying or editing content, (3) Working with tracked changes, (4) Adding comments, or any other document tasks"
license: Proprietary. LICENSE.txt has complete terms
```

The description first states what the skill can do, then lists its triggers for .docx files: creating documents, modifying or editing content, working with tracked changes, adding comments, or any other document tasks.